Hana, a platform administrator at a freight company, moves a shipment-summary job to a different workspace. The unchanged request that ran yesterday is now refused with HTTP 400.

She opens the response body from the Claude API's Messages API (`POST /v1/messages`) and finds `access_transparency_not_approved` in `error.details.error_code`. The code means that Access Transparency applies to this request and that Anthropic has not approved it for the relevant party. That party is the request's user profile, or the organization when the request has no user profile.

Hana has three routes. She can use a user profile that has been approved; a request is attributed to a profile through the `anthropic-user-profile-id` header. She can use a workspace without Access Transparency, provided her organization has one. Or she can contact Anthropic support.